The SumUp plugin for Claude is used by asking Claude to help build a SumUp payment integration. Its marketplace listing suggests four example prompts:

- "Integrate SumUp card payments into my Android POS app"
- "Add SumUp online checkout to my e-commerce site"
- "Set up SumUp Cloud API to control a Solo card reader remotely"
- "Add SumUp payment processing to my Node.js backend"

POS in the first prompt stands for point of sale.